**I'm not a lawyer and haven't talked to ours yet about closing a gap. Does the regulatory-legal plugin help me get ready for that conversation?**

It does. When a non-lawyer tries to close a gap or certify compliance and has not yet reviewed it with an attorney, the gap-surfacer skill in Anthropic's regulatory-legal plugin supplies a brief to bring to one. The brief has six parts:

- The gap itself: the requirement, its source, and what the policy diff (the comparison of the regulation against your policies) found
- What the proposed resolution does and does not cover
- Any residual gap or ambiguity
- Open questions and what is unresolved
- What could go wrong
- What to ask the attorney

Claude is told not to close the gap or produce the certification without an explicit yes at this gate.